**Q: I inherited an MCP tunnel in claude.ai from a coworker, and I'm about to roll out the Claude Enterprise tunnel stack 3.0.0. How can I tell if the existing one is from the early preview, and does that change anything?**

Look at the tunnel's page in claude.ai. It is a research preview tunnel if the page shows a **Beta** badge, shows **Beta token**, or has no **Connect tokens** section. Any one of those three signs is enough, so check for the missing section even when you see no beta label.

It does change where you start. A research preview tunnel has its own migration path, so read Anthropic's "Upgrading from research preview" guidance first. Moving an install to a later release is covered separately, under "Upgrade to a new release."